# Briefing: The Node/TypeScript MCP Server Guide in anthropics/skills

**What it is.** Anthropic's public GitHub repository `anthropics/skills` holds skills, which are folders of instructions, scripts and resources that Claude loads dynamically for specialized tasks. One of them, mcp-builder, includes the reference file `skills/mcp-builder/reference/node_mcp_server.md`, titled "Node/TypeScript MCP Server Implementation Guide". MCP stands for Model Context Protocol.

**Who should use it.** The guide is written for v1 of the TypeScript SDK, the package `@modelcontextprotocol/sdk`. It opens by limiting its audience to projects that already depend on v1, and it sends anyone building a new server to the v2 guide.

**What it covers.** The document collects best practices and examples for implementing MCP servers in Node and TypeScript. Its topics are project structure, server setup, patterns for registering tools, input validation with the Zod schema library, error handling, and complete working examples.

**What the SDK supplies.** The guide lists four things that the official MCP TypeScript SDK provides:

- the `McpServer` class, which initializes a server
- the `registerTool` method, which registers a tool
- Zod schema integration, which validates input at runtime
- type-safe implementations of tool handlers

**The rule it marks as important.** Only the modern APIs should be used: `server.registerTool()`, `server.registerResource()` and `server.registerPrompt()`. Older, deprecated approaches are ruled out, among them `server.tool()`, `server.setRequestHandler(ListToolsRequestSchema, ...)` and manual handler registration. The stated reason is that the `register*` methods offer better type safety and handle schemas automatically, which makes them the recommended approach.